The level of detail a report needs decides which Claude for Government tenant analytics file to export. One combined line for all selected organizations comes from **Totals**. A line per selected organization, idle ones included, comes from **By organization**. Usage per organization, product, and model comes from **By organization, product, and model**. Tenants whose organizations use more than one billing account also get **By billing account**, and **This table** copies the loaded table for ranges up to 31 days. After loading the days and organizations on the tenant admin portal's beta **Analytics** page, pick the file under **Download CSV**.